# Questions and answers: images from Claude Agent SDK custom tools

**Which images does Claude actually see?**
When a custom tool in the Claude Agent SDK returns an `image` block in PNG, JPEG, GIF, or WebP format, the picture is passed to Claude as visual input.

**What happens with some other format?**
The image is saved to disk, and what reaches Claude is text giving the file's path. A tool that copies its `mimeType` from a remote server's `content-type` header can end up on either route, depending on the type of image it fetched.

**How does a Python `@tool` handler build the block after downloading?**
It fetches with `httpx.AsyncClient`, encodes `response.content` with the `base64` module, and decodes the result to an ASCII string. The header lookup falls back to `image/png`:

```python
async with httpx.AsyncClient() as client:
    response = await client.get(args["url"])

return {"content": [{"type": "image", "data": base64.b64encode(response.content).decode("ascii"), "mimeType": response.headers.get("content-type", "image/png")}]}
```

**What does the same step look like in a TypeScript `tool()` handler?**
The response's array buffer goes into a `Buffer`, which produces the base64 string. The `??` operator supplies the same `image/png` default when the header is absent:

```typescript
const response = await fetch(args.url);
const buffer = Buffer.from(await response.arrayBuffer());
const mimeType = response.headers.get("content-type") ?? "image/png";

return { content: [{ type: "image", data: buffer.toString("base64"), mimeType }] };
```

**Do the field names differ between the languages?**
No. Both handlers return a `content` array whose image block uses `type`, `data`, and `mimeType`; only the way the bytes are read and encoded changes.